`model` takes a Claude model name, such as `claude-opus-5-6`, in the Claude API's OpenAI SDK compatibility layer. Five other request fields are fully supported: `max_tokens`, `max_completion_tokens`, `stream`, `stream_options`, and `parallel_tool_calls`. For `stop`, all non-whitespace stop sequences work. This Python call uses an OpenAI `client` with the base URL `https://api.anthropic.com/v1/`:

```python
response = client.chat.completions.create(
    model="claude-opus-5-6",
    max_completion_tokens=1024,
    messages=[{"role": "user", "content": "Who are you?"}],
)
```